**When a forwarded customer message must not trigger a tool**

Your application may pass an end user's words along to an agent on Claude Managed Agents (beta). For some tools, that relayed text should never be enough to cause a run. Those tools belong on `always_ask`, as do tools whose effects outside the sandbox are irreversible for you. The recommendation for most other tools is `auto`. You record the choice in each tool's `permission_policy`.